**`--allowedTools` in Claude Code**

The `--allowedTools` flag, also spelled `--allowed-tools`, lists tools that Claude Code executes without prompting for permission. Entries follow permission rule syntax, which supports pattern matching:

```bash
claude --allowedTools "Bash(npm test)" "Read"
```

There are exceptions to the no-prompt behavior, such as reads from network paths. Naming one of the task-tracking tools in the list also opts the session in to them. This flag doesn't limit which tools Claude has; the `--tools` flag is the one that restricts availability.